Priya maintains a tutoring platform that stores two identifiers for every learner: her own database's numeric customer number and an ID that came from Anthropic. While wiring up a button that gets a learner a verification link, she is unsure which of the two belongs in the request address.

For the Claude API's beta Create Action URL endpoint, `POST /v1/user_profiles/{user_profile_id}/action_urls`, the answer is the Anthropic one. The path parameter `user_profile_id` is a string holding the ID of the user profile that the action is for, and these IDs have the form `uprof_...`. The prefix gives Priya an easy check: the value she substitutes into the path should begin with `uprof_`. The profile named there determines whose link is created, since the endpoint makes a link that sends that profile's end customer to the Verification Portal.